An assistant principal argues at a staff meeting that student chat monitoring should flag anything remotely worrying, since too many alerts seem safer than too few. A dean asks what the extra alerts would cost.

Keanon O'Keefe, Senior Product Manager for AI Trust, Safety, and Quality at the K-12 AI platform MagicSchool, addressed this in a Q&A with Anthropic. He said that flagging the wrong issues or unnecessary concerns "creates noise, erodes trust, and risks missing a true concern." When incorrect alerts that require a rapid response reach designated action channels, he added, the reputational harm extends well beyond noise. O'Keefe also named the opposite error. Missing a dangerous message prevents a teacher or administrator from addressing the student and intervening quickly and appropriately. In his account, both mistakes carry a cost.